**`Skill(...)`, `Agent(...)` and `WebFetch(...)` rules**

Three Claude Code permission rule formats each target one tool and match on a different kind of value.

```
Skill(deploy *)
Agent(Explore)
WebFetch(domain:example.com)
```

`Skill(deploy *)` applies to the Skill tool and matches by skill name. `Agent(Explore)` applies to the Agent tool, which spawns subagents, and matches by subagent type. `WebFetch(domain:example.com)` applies to the WebFetch tool, which fetches content from a URL, and matches by domain.